**Q: What headings go in a plan.md?**

The sample plan.md in Anthropic's AI-native SDLC playbook (August 21, 2026) has four sections: "Files that change," "Order of work," "Risks," and "Proof," the last holding the tests and checks that show the change works. A plan.md is the implementation plan an engineer approves in Claude Code's plan mode before code is written. The sample covers an example feature, claims status self-service:

```
# Plan: claims status self-service (from intent.md 2026-06-02)

## Files that change
portal/src/claims/StatusPanel.tsx (new), claims-api/routes/status.py,
claims-api/tests/test_status.py

## Order of work
1. Add the status endpoint behind existing auth.
2. Panel against the endpoint.
3. Wire into the portal nav.

## Risks
The claims-core API rate-limits at 50 rps; the panel must cache.

## Proof
test_status.py covers the four claim states; screenshot matches the
approved mock.
```